In the Managed Agents API (beta), `archive` is the only removal operation offered for Agents and Session Threads. Neither resource has a `delete` method. An agent is a saved configuration that sessions are created from, and session threads live under the `sessions.threads` namespace. In the Python and TypeScript SDKs the methods are `client.beta.agents.archive` and `client.beta.sessions.threads.archive`. The Go SDK names them `client.Beta.Agents.Archive` and `client.Beta.Sessions.Threads.Archive`.